A member of a Claude Team organization who finds no "Automatically approve" entry in the mode selector may be seeing an owner's choice: Allow "Automatically approve" mode has been switched off. Being unable to skip approvals for the built-in browser or for scheduled tasks points to Allow "Skip all approvals" mode. If remotely run scheduled tasks are disabled for everyone, the setting to look at is Scheduled tasks. All three apply to the unified chat and Cowork experience and live in Organization settings > Capabilities.